Slide captions on a digital-signage product must be neither too short nor too long, and display time has a floor and a ceiling. The developer writes those limits into the JSON schema that describes Claude's reply, using `minLength`, `maxLength`, `minimum` and `maximum`.

All four keywords are examples of constraints that Claude's structured outputs feature, which shapes replies to a JSON schema, doesn't support. What happens next depends on the SDK. Most Claude SDK helpers take the keywords out of the schema they send and append each one to the description of its field, so Claude sees the limit as text. The Java SDK does no such rewriting. Its local schema validation, a check the SDK runs without sending a request, rejects unsupported constraints. A signage backend written in Java would therefore see the schema refused, where most other helpers would send a simplified version.